A help desk lead at a hotel group likes the idea of an AI agent answering staff in chat, but one question holds him back. What stops the agent from making up its own procedure when someone asks for something unusual?

Serval, the Claude-powered service management platform listed on Claude Marketplace, states a limit on this point. Its listing says the help desk agent resolves requests in Slack or Microsoft Teams "using only workflows admins have approved and published." Those workflows come from Catalyst, Serval's AI agent powered by Claude, which drafts a code-based workflow from an admin's plain-language description. An admin reviews the draft and publishes it. By Serval's account, then, the set of workflows that the help desk agent can use is the set that the lead's admins have signed off on.